**Mark Pike on whether Claude replaces lawyers**

Mark Pike, Associate General Counsel at Anthropic, summed up his legal team's use of Claude in an article that the company published on December 8, 2025, titled "How Anthropic's legal team cut review times from days to hours with Claude." "We're not replacing lawyers," he said. "We're pushing out the frontier of what's possible. We're empowering them with the skills and tools they need to get their best work done."